A setup token for a Claude Enterprise MCP tunnel lets whoever holds it add or revoke a certificate authority (CA) on the tunnel. That power lasts until the token is revoked or expires. A running install has no need for the token, so revoke it as soon as setup passes. An Owner does this under **Setup tokens** on the tunnel's page.